Configured rate limits on Claude Platform, whether set for an organization or for its workspaces, became something an administrator could query in code on April 24, 2026. An internal tool run by an administrator could, for example, look up the limits configured for the organization's workspaces. The interface Anthropic released for this purpose was the Rate Limits API.